# Code review: two `managedMcpServers` entries for Claude Desktop on 3P

The draft below deploys a remote server with a headers helper (an executable that prints request headers as JSON) and a local `stdio` server. It has four problems.

```json
[
  {
    "name": "ticketing",
    "transport": "http",
    "url": "https://tickets.example.corp/mcp",
    "headersHelper": "%ProgramFiles%\\Corp\\corp-sso-token.exe",
    "headersHelperArgs": ["--client-secret", "s3cr3t"]
  },
  {
    "name": "inventory",
    "transport": "stdio",
    "command": "C:\\Users\\Public\\inventory.exe",
    "args": ["--config", "C:\\Program Files\\Corp\\inv.json", "--read-only"],
    "platformOverrides": {
      "darwin": {
        "command": "/opt/corp/bin/inventory",
        "args": ["--config", "/opt/corp/inv.json"]
      }
    }
  }
]
```

**Variable in the helper path.** Write the full Windows path with its drive letter: `C:\\Program Files\\Corp\\corp-sso-token.exe`. The helper, and any script that `headersHelperArgs` names, needs a folder that only administrators can change, because Claude Desktop runs the helper under each user's operating-system account.

**Secret in the arguments.** One argument per list item, in order, is the right shape, but the secret has to go. Arguments are visible in the app log and to other processes on the device. An app version that doesn't read `headersHelperArgs` starts the helper with no arguments.

**Location of the local program.** Move `inventory.exe` under `C:\Program Files`. Every file named by `command`, `envHelper`, and `args`, and any script named by `envHelperArgs`, belongs in an administrator-only folder.

**Incomplete override.** The layout is correct, with Windows values in the entry and macOS values under `darwin`. However, an override replaces the entry's whole value on that operating system, so macOS devices lose `--read-only`. Write `args` in full.

Before merging, confirm that macOS and Linux devices are updated. A Claude Desktop version from before `platformOverrides` uses the entry's own values on every device, which here are Windows paths.